The QuickDesign skill's template for a scripted video prompt has four lines. The first refers to the user's reference image as `@Image1` and describes the setting. The second carries the full script verbatim after the gender-neutral `The person says:`. The third rules out a music score, subtitles and on-screen text, and the last sets the vertical format.

```
@Image1 in the same setting. Standing at the kitchen counter.
The person says: "<full script verbatim>".
No music score. No subtitles or on-screen text.
Vertical 9:16 format.
```

The skill belongs to the quickdesign plugin in anthropics/claude-plugins-community.